**`tool_result` / `toolResult` and the tool runner execute in your API process**

`tool_result` (spelled `toolResult` in TypeScript) and the tool runner are two ways to execute calls of the beta browser toolset in the Claude SDKs. Either way, the toolset runs inside the process of the code that calls the Claude API. That code holds your API key and the conversation, so it should live outside the browser's container. As a result, the toolset and the browser see different filesystems, and the rules for remote browsers apply to the setup.